**Worked example: one circuit breaker trip, start to finish**

A Claude Enterprise organization uses Inference hooks, so Anthropic asks its AI security server for an allow or deny verdict on governed requests. A bad proxy change makes the endpoint answer every call with a redirect.

**First failures.** A redirect is a non-200 status and therefore a webhook failure, in the same class as a timeout, an unreachable endpoint, or an unparseable or oversized body. Anthropic does not convert it to a deny. Whether each request is blocked or proceeds without inspection depends on the organization's failure handling setting.

**The trip.** The failures persist and are attributable to the server, so the circuit breaker trips. Enforcement stops, calls to the server cease, and failure handling now governs all requests. The Activity Feed gains exactly one `inference_hooks_circuit_breaker_tripped` entry. Nothing else in the feed describes this stretch, since per-request Inference hooks activities pause until the breaker resets.

**From 3 minutes on.** Anthropic starts recovery checks, no more often than about once a minute. Each one is the signed **Test connection** prompt, identifiable by `source.application` equal to `config-test` and free of user content. The first check meets the redirect and fails, so the breaker stays tripped and checking goes on.

**The fix.** The team repairs the proxy, and the next check receives HTTP 200 with this body:

```json
{"action": "allow"}
```

Enforcement resumes. A valid deny would have reset the breaker equally well, and a files-only server would also have needed to reply.

**An alternative path.** Had an Owner changed the configuration mid-incident, the automatic checks would have stopped. An Owner can re-enable **Enforce verdicts** at any point.